**How the Claude Security plugin divides the work of writing patches**

The Claude Security plugin for Claude Code can turn confirmed scan findings into suggested fixes delivered as patch files. Its fix job produces output in two halves. The first is a working record, `patches.json`, which the Security Lead agent writes by hand. The second is the set of products that a script, `patch_artifacts.py`, renders from that record together with the raw diffs that git wrote.

This split follows the same pattern as the plugin's `report-spec.md`. The model narrates and decides, and the script writes the files. The stated purpose is that no byte of a diff and no confidence claim is ever re-typed by a model on its way to the user. One consequence is that patches are byte-faithful: whatever diff git produced arrives in `F<n>.patch` unchanged, and that holds for files with CRLF line endings and for files that are not UTF-8.

The Security Lead writes the record into the patch working ground, at this path:

```
<report dir>/.claude-security-run/patch-<ts>/patches.json
```

The file holds a single object with a `units` array, and each selected finding gets one entry. Three fields appear on every unit. The `id` is the finding's id and must match `^F[0-9]{1,9}$`, as `F1` and `F5` do; it is the only value derived from the report that is acted on. The `title` quotes the finding's title. The `status` takes one of three values: `patch_written`, `declined` or `skipped_stale`. Most other fields depend on that status, so a unit with a written patch and a unit with no patch carry different contents.